**What `Input tag 'advisor_20260301'` means for Claude Code**

A `400` or `422` message that names a tool type following the words `Input tag`, as in `Input tag 'advisor_20260301'`, tells Claude Code that the LLM gateway or its upstream provider doesn't recognize that entry in `tools`. From v2.1.280, the client resends once with the entry and its matching `anthropic-beta` value removed; older versions made no such attempt. Requests to the same base URL then leave both out, and `/advisor` is unavailable, until Claude Code exits. The entry being dropped is the advisor tool.